A contractor who switches between two clients' accounts tries to update an agent and is told his login targets the wrong place. He is in a self-hosted sandbox demo from anthropics/claude-quickstarts, and `ant apply` prints a message of this form:

```
tracks resources on workspace X, but the credentials in use target Y
```

`ant apply` records the IDs of the resources it creates in `claude-lock.json`. The message means that file was written with different credentials, from another `ant` profile or another organization, than the ones now active.

The demos' runbook offers two ways out. To keep working with the existing resources, he re-runs `ant apply` with the original profile by passing `--profile`. To work in the current workspace instead, he deletes the lockfile, and applying again creates fresh resources there.